**Do I learn a run's phases up front, or only as each one begins?**

Up front. A workflow run in Claude Managed Agents (beta) opens with `workflow_run.created`, and that event lists the phases the workflow declares:

```json
"phases": [
  {
    "id": "wrph_01Kd3a1f3",
    "name": "Read the contracts",
    "description": "Reads each contract for the clause."
  },
  { "id": "wrph_01Kd3b7c9", "name": "Reconcile the findings", "description": null }
]
```

Keep this list, because later events such as `workflow_run.phase_started` identify a phase only by `workflow_run_phase_id`, for instance `wrph_01Kd3a1f3`. That value is one of the listed `id` values, yet the API doesn't guarantee it, so handle a phase ID that isn't in the list. A phase's `description` can be `null`.